**Worked example: an in-house team in the US, UK and EU**

Suppose an in-house legal team at a company whose regulatory footprint covers the US, UK and EU runs the policy-starter skill from the ai-governance-legal plugin in Anthropic's claude-for-legal repository:

```
/ai-governance-legal:policy-starter
```

After the team picks its policy sections, the skill has Claude request two further inputs. For audience, the options are all staff, legal team only, attorneys plus staff, or a client-facing version also needed; the team answers "all staff", which shapes the tone and glossary. For deployment context, the options are law firm, in-house legal at a company, legal aid or clinic, and government; the team chooses in-house, which steers the search for model policies.

Because three jurisdictions apply, the skill directs Claude to use all three lists. The American material is ABA Formal Opinion 512, the ILTA model policy, CLOC templates, peer firms' published AI policies and state bar guidance, which the skill says CA, FL, NY and TX have all published. The British material comes from the Solicitors Regulation Authority (risk outlook), the Law Society (AI principles), the ICO (AI guidance) and the Bar Council. For the EU, Claude turns to the EU AI Act compliance framework, including Article 4 on AI literacy and Article 17 on quality management, plus EDPB guidelines, EU institutions' AI policies and national DPA AI guidance from CNIL, DSB, Garante and AEPD.

Divergences must be noted. The skill's example that fits this team is that the EU requires human oversight documentation the US doesn't; its other two concern Australia's voluntary ethics frameworks and Singapore's sectoral regulation.

Each source the draft uses is recorded in a "Sources" block at the top, with name, URL, access date and what was taken. Had web search been unavailable, the reviewer note would state that the draft rests on training knowledge alone and needs verifying against current versions before adoption.